Leila manages a help desk whose agent classifies, researches, routes and answers tickets from a queue. A colleague proposes clearing out the agent's history after only about 5,000 tokens, and she fears that quality will suffer.

The proposal describes SDK-based context compaction with a 5k threshold, where `tool_runner` in the Anthropic Python SDK (0.74.1 or later) replaces the history with a summary:

```python
compaction_control={
    "enabled": True,
    "context_token_threshold": 5000,
}
```

The Claude Cookbook of November 24, 2025 explains why 5k works well for ticket processing. Each ticket generates substantial tool results, but tickets are independent. Once Ticket A is resolved, its detailed knowledge base searches are not needed for Ticket B.

Leila's team should still test values, because 5,000 was picked for demonstration and too low a threshold lets the summary trigger another compaction. Server-side compaction is recommended for Opus 4.6.